**How do I remove spec-ID rules with the TRES Finance plugin for Claude Code?**

Spec-ID rules name the exact acquisition lot to use when an asset is disposed of, overriding the default strategy (such as FIFO) for specific transactions. The plugin's tres-cost-basis skill removes them with the GraphQL mutation `deleteSpecIdRules`. Its one argument, `subTransactionId`, has the type `ID!`, so it is required, and the mutation returns `success`.

```graphql
mutation DeleteSpecIdRules($subTransactionId: ID!) {
  deleteSpecIdRules(subTransactionId: $subTransactionId) {
    success
  }
}
```

Because this is a mutation, the skill tells Claude to confirm with the user before running it. It also tells Claude to remind the user that spec-ID changes take effect only after cost basis is recalculated.